**Is there a ceiling on how many subagents Claude Code runs at once?**

Yes. Version 2.1.217 of Claude Code introduced a cap on subagents running concurrently, and its default was 20. The stated purpose was to keep a single message from fanning out an unbounded number of background agents.

The cap can be overridden with the `CLAUDE_CODE_MAX_CONCURRENT_SUBAGENTS` environment variable. Take care not to confuse it with `CLAUDE_CODE_MAX_SUBAGENT_SPAWN_DEPTH`, a separate variable from the same release's notes, which controls how deeply subagents may nest and not how many run at the same time.